**Create Plugin (Claude API, beta)**

Create Plugin is a beta organization endpoint of the Claude API, called with `POST` on `/v1/organizations/plugins`. It creates a Plugin that the organization owns, together with that Plugin's first version. The caller does this by uploading the files of the first version, so the Plugin and its initial version come from one request.

```http
POST /v1/organizations/plugins
```